**I'm writing a parser for the Bedrock send-events response in Managed Agents. How many kinds of event do I have to handle?**

Six. On Amazon Bedrock, the beta Managed Agents endpoint `POST /anthropic/v1/sessions/{session_id}/events` answers with a `data` array of sent events, and each element is one of these types:

- `BetaManagedAgentsBedrockUserMessageEvent`
- `BetaManagedAgentsBedrockUserInterruptEvent`
- `BetaManagedAgentsBedrockUserToolConfirmationEvent`
- `BetaManagedAgentsBedrockUserCustomToolResultEvent`
- `BetaManagedAgentsBedrockSystemMessageEvent`
- `BetaManagedAgentsBedrockUserMCPElicitationResponseEvent`

In order, they cover a user message, an interrupt, an approval or denial of a pending tool execution, the result of a custom tool execution, a mid-conversation system message, and an answer to an `agent.mcp_elicitation` event. A parser with a branch for each of the six covers every element type of that array.